**New to this. Does the `cma-sandboxes` Helm chart for Claude Managed Agents set everything up, or do I need to prepare my Kubernetes cluster first?**

You prepare it first. The chart, which runs one Claude Managed Agents (beta) sandbox per session, expects several things to exist before the install.

In the cluster:

- The Agent Sandbox controller (on Google Kubernetes Engine, the Agent Sandbox add-on)
- Nodes that run gVisor
- A network plugin that enforces NetworkPolicy

In your own namespace:

- Restricted Pod Security Standard labels
- A Secret with the environment ID and environment key
- The TLS certificate for the dispatcher, the component that claims work and starts pods

GKE adds version and maintenance exclusion requirements. The install guide in the `anthropics/anthropic-cli` GitHub repository has steps for each kind of cluster.